**Text editor tool on Claude Haiku 5.5: which version and which name? Coming from Claude Haiku 3.**

The version is `text_editor_20250728`, and its tool name is `str_replace_based_edit_tool`. That's the target whether your code started on Claude Haiku 3 or on Claude Haiku 3.5.

One command is missing from this version: `undo_edit`. Look through your integration for anything that depends on it, such as a dispatch branch or a prompt that tells the model to undo its last edit, and rework those parts. Also check any code that routes tool calls by name, so that it recognizes `str_replace_based_edit_tool`. If you don't use the text editor tool at all, you can skip this migration step.